**How to check a lead reply against the speed-to-lead rules**

The speed-to-lead skill, part of Anthropic's Small Business plugin, gives Claude a set of rules that apply to every reply it writes to an inbound lead. A draft can be checked against them in this order.

1. **Read the thread.** If a human has already responded, Claude must not reply under that response.
2. **Count the words.** The reply stays under 100, since the prospect is contacting competitors in the same sitting.
3. **Compare any proposed times with the calendar.** Only real times may be offered. A slot that turns out to be taken costs a second exchange at the moment speed mattered.
4. **Remove any automation disclaimer.** The skill says "This is an automated response" undoes the whole benefit, and tells Claude to write as the owner, plainly.
5. **Cut invented familiarity.** The draft may reference only what the prospect actually wrote.
6. **Match the register.** Someone who sent three words gets a short reply, while someone who wrote in detail gets a fuller answer.
7. **If the lead is in the Unclear bucket, count the questions.** An Unclear lead is one whose sorting is not yet settled, and the draft should ask exactly one question, the one that resolves it. A four-question form loses the lead.

The skill's made-up example of an Unclear reply is short, is written as the owner, and asks a single thing:

```
Hi Sam,

Happy to help with this — one thing I need first: is this for a commercial
building or a house? Changes who I'd send and what it runs.

Thanks, Ray
```